**`response.content` and the download step in the Excel example**

After the `xlsx` Skill creates a workbook, the Claude Skills Cookbook's Excel example iterates over `response.content` and stops at the first `tool_result` block whose output mentions `file_id`. It parses the ID with a helper named `extract_file_id`, downloads the file through `client.files.download`, and writes the result of `.read()` to a local file opened in `"wb"` mode.

```python
file_id = None
for block in response.content:
    if block.type == "tool_result" and hasattr(block, 'output'):
        if 'file_id' in str(block.output):
            file_id = extract_file_id(block.output)  # Parse the file_id
            break

if file_id:
    file_content = client.files.download(file_id=file_id)
    with open("outputs/budget.xlsx", "wb") as f:
        f.write(file_content.read())
```